Project-based organization on Claude Platform dedicates a workspace, a division of an organization's API usage, to one project or product. Its usage and costs can then be tracked separately from everything else the organization runs. Each such workspace should carry a name that makes its purpose clear, such as "Production - Customer Chatbot" or "Dev - Internal Tools".